**Starting work in another repository**

Marek freelances for three clients and keeps each repository under `~/clients`. He wants Claude Code to update dependencies for the bakery client while he works on something else, and he needs the job to run in the right folder.

Claude Code's background sessions fit this, since they run without a terminal attached. They are managed in agent view (`claude agents`), which is in research preview. Marek can choose the directory in three ways. He can open `claude agents` inside `~/clients/bakery`. He can open it in the parent, `~/clients`, and mention the child repository with `@<repo>` in the prompt, as in `@bakery update the dependencies`. Or he can start the session straight from the shell:

```bash
cd ~/clients/bakery
claude --bg "update the dependencies"
```